# Compaction in Claude API agent loops

An agent loop on the Claude API resends its whole message history on every turn, so a large tool result keeps occupying the context window long after it arrived. Two server-side features reduce that load, and they address different kinds of content. Context editing removes material that has gone stale. Compaction handles material that the agent still needs but that is too bulky to carry word for word: it shrinks the conversation as a whole once the conversation becomes too long.

Both features are configured in one place, the `edits` array inside the `context_management` request parameter. Compaction is switched on by adding this entry to that array:

```python
{"type": "compact_20260112"}
```

The request goes through the beta Messages endpoint, which is `client.beta.messages.create` in the Python SDK, with the beta flags `context-management-2025-06-27` and `compact-2026-01-12`.

Compaction is driven by a trigger, meaning a token threshold. Tool use clearing, the context edit that removes older tool results, works the same way: each fires when accumulated results push the history past the threshold. What happens next differs. Clearing drops the older content, whereas compaction has the API summarize the older turns in place. An agent working through a queue of insurance claims therefore retains a compressed account of the claims it has already decided.

By default the trigger is 150K input tokens, and its floor is 50K. Thresholds of that size make server-side compaction most useful for long-horizon loops, with computer use and deep research as typical cases.

A second form, on-demand compaction, is in beta. With it, the developer asks for the summary directly and does not wait for a trigger to fire.